An online bookstore is outgrowing its database server. The engineer on the job wants a short Python script that asks Claude Opus 5.6 for a relocation plan, shows output as it arrives, and includes a digest of the reasoning behind the plan.

The Claude Python SDK does this with `client.messages.stream` and a `thinking` parameter:

```python
client = anthropic.Anthropic()

with client.messages.stream(
    model="claude-opus-5-6",
    max_tokens=20000,
    thinking={"type": "adaptive", "display": "summarized"},
    messages=[
        {
            "role": "user",
            "content": "Plan a no-downtime move of a 2 TB orders table.",
        }
    ],
) as stream:
    for event in stream:
        if event.type == "content_block_delta":
            delta = event.delta
            match delta.type:
                case "thinking_delta":
                    print(delta.thinking, end="", flush=True)
                case "text_delta":
                    print(delta.text, end="", flush=True)
```

Adaptive thinking lets Claude determine whether to think, so a run may print no summary. The `"summarized"` display requests the reasoning summary, which many models omit by default. On Claude Opus 5.6 the summary is sent once the reasoning has ended, so the terminal pauses before it appears.